**Briefing: Claude Code's experimental advisor is being switched off**

Anthropic published a Claude changelog entry on December 21, 2026, labeled "Deprecated", about the advisor in Claude Code. The advisor is an experimental feature that brings a second model's input to a task. Anthropic announced that it would turn off starting January 5, 2027 when Claude Code is used through Anthropic's own API and apps.

**Where the change applies.** Three surfaces are named: the Claude Code CLI, Claude Desktop, and VS Code. The condition in each case is that Claude Code is being used through Anthropic's own API and apps. One exception is stated, which is Claude Enterprise in AWS Marketplace.

**Why Anthropic made the change.** The company's explanation was that models have become much more capable since it introduced the advisor. In its words, "most tasks no longer need a second model's input." The claim covers most tasks rather than all of them.

**What remains available.** The January 5 date does not make the advisor unreachable. Anthropic said that, for now, users can turn it back on with an environment variable. Doing so has a usage or billing consequence: while the advisor is on, its calls either count toward the plan's usage limits or are billed. Which of the two happens depends on the user's plan and on the advisor model.